**Q: Time saved and revenue impact for ChatPlace creators?**

Active creators on ChatPlace, the Claude-powered growth platform for Instagram creators, reported saving 15-20 hours per week, according to Anthropic's case study on the company. Those hours span two kinds of work: producing content and managing direct messages (DMs). The same case study gives revenue increases of 15-40% for active users, attributed to posting consistently and responding to leads faster. Both ranges are reported figures, and both apply to active users of the platform.